**Q: My chat app puts the current time in the system prompt, and after a fallback the original model keeps getting tried again. Related?**

Probably. Sticky routing, the part of the Claude API's server-side fallback beta (`server-side-fallback-2026-07-01`) that sends later turns straight to the fallback model that answered, needs a match. The request has to start with the same `system`, `tools` and messages, and it has to name the same model. A `system` value that changes each turn doesn't meet that condition.

Two more limits apply. The routing is scoped to one workspace, and it lasts about 1 hour from the latest request that it served. Even a matching request can run the requested model again, since the routing is best effort.